**Can I stop a Claude Tag credential from being sent anywhere except our one API, and keep it read-only?**

Yes, in an Anthropic-hosted environment. There, a Claude Tag credential travels only to the hosts you named when you added it, so it isn't attached to requests bound for other hosts. You can narrow the credential further, to one host, to one path prefix, or to read-only methods. For your case, name just the API's host and restrict the credential to read-only methods; use a path prefix if Claude should reach only part of that API. The named-hosts guarantee is specific to Anthropic-hosted environments, so don't assume it for sessions behind a self-hosted Agent Proxy, the network layer that injects credentials.